Claude Cowork lets a user stop a run that is substantially off track. After stopping it, the user refines the prompt and starts again with what they learned from the first attempt. This option sits alongside interrupting Claude mid-task to redirect it, which is the other way to course-correct when the work uses the wrong source, format or tone.